**Extracting a value in Python without parsing broken output**

An extraction script should never hand truncated or missing JSON to a parser. With Claude API structured outputs in the Python SDK, it sends a `json_schema` format inside `output_config`, picks the final `text` block from `response.content`, and decodes that block with `json.loads`. The decoding runs only under one condition, `response.stop_reason == "end_turn"`, and otherwise the script prints the stop reason.

```python
client = anthropic.Anthropic()

response = client.messages.create(
    model="claude-opus-5-6",
    max_tokens=1024,
    messages=[
        {"role": "user", "content": "Extract the product: Maria ordered a desk lamp."}
    ],
    output_config={
        "format": {
            "type": "json_schema",
            "schema": {
                "type": "object",
                "properties": {"product": {"type": "string"}},
                "required": ["product"],
                "additionalProperties": False,
            },
        }
    },
)

if response.stop_reason == "end_turn":
    texts = [block.text for block in response.content if block.type == "text"]
    print(json.loads(texts[-1])["product"])
else:
    print(f"No usable output: {response.stop_reason}")
```